An associate inherits a status sheet that nobody has touched for a month. It shows dates that have quietly passed and still lists two transactions that fell apart in the spring. She wants rules to keep this from recurring.

The deal-tracker skill in the investment-banking plugin of Anthropic's anthropics/financial-services repository gives three upkeep rules, each with a reason. First, update the tracker weekly at minimum, because "stale trackers are worse than no tracker". Second, flag deals where milestones are slipping, because "early warning prevents surprises". Third, archive closed or dead deals separately, to "keep the active view clean".

Applied to her sheet, the two collapsed transactions move to a separate archive, deals with slipping milestones are flagged, and the tracker is refreshed at least once a week from then on.